**Q: uplift vs transform vs reimagine in code-modernization: how does the assessment pick?**

The plugin's modernize-assess command routes its recommendation by the kind of move involved:

- A move to a newer version of the same technology, or of its supporting platform, goes to `uplift`.
- A rewrite in another technology, done piece by piece, goes to `transform`.
- A rebuild on a new architecture goes to `reimagine`.

Claude writes the chosen command into the Recommended Modernization Pattern part of `ASSESSMENT.md`, next to the recommended pattern and its one-paragraph rationale. If the recommendation is Rehost (move as is) or Replace (buy or adopt a product), none of the three applies, because those two patterns change no code.